**I keep trying `https://` against my local self-hosted Claude Managed Agents server, and a colleague wants to connect from her desk too. What address does the Compose stack really expose?**

Drop the `s`: the Docker Compose stack serves plain HTTP, on port 8400. By default it publishes that port only on the Docker host's loopback address, `127.0.0.1`, so from the host itself the base URL is:

```text
http://127.0.0.1:8400
```

With that default, the port is meant for clients on the host, not for your colleague's machine. There is one exception to check for. Under some Docker Engine releases before 28.3.3, machines on the host's local network can reach the port too. The stack asks for the latest Docker Engine, and it is for development rather than production.